**Q: I thought Claude only answers in Slack when someone tags it. Why did it reply to a channel post that had no @-mention?**

Claude Tag can reply without a tag. Each Slack channel has a **How Claude participates** setting that decides whether Claude may answer top-level messages that don't mention it, and the default is **Respond automatically**. With that value, someone can post in the channel without `@Claude` and get a reply from Claude in a thread.

To stop those replies, set **How Claude participates** to **Only when @-mentioned** in the channel where they're appearing. One other cause is worth checking: in a channel where someone has told Claude which kinds of untagged messages to answer, Claude answers those kinds as well.